# How to Verify Inputs Before Charting an Initiating-Coverage Report

The initiating-coverage skill, part of the equity-research plugin in Anthropic's anthropics/financial-services repository on GitHub, has Claude run an input checklist before Task 4 (Chart Generation) begins. The checks proceed as follows.

1. **Confirm the Task 1 company research document exists.** It should cover company history and milestones (charts 05, 06), the management team and org structure (07), the product portfolio (08), customer segmentation (09), the competitive landscape (16, 17, 18) and sizing of the total addressable market, or TAM (15).

2. **Open the Task 2 financial model Excel file.** Look for revenue by product (chart 03), revenue by geography (04), historical and projected financials (02, 10, 11, 12), Bull/Base/Bear scenario analysis (14) and operating metrics (13).

3. **Check the valuation tabs that Task 3 added to the model.** These need a discounted cash flow (DCF) sensitivity matrix (chart 28), DCF calculation details (29), comparable companies data (30, 31) and valuation ranges (32).

4. **Test access to external data.** Chart 01 needs historical stock price data, which comes from Yahoo Finance, Bloomberg or similar sources. Historical valuation multiples feed chart 34 and are optional.

5. **Act on any failure.** If Task 1, 2 or 3 is incomplete, charting does not begin, because the charts would come out incomplete. Claude is instructed to stop immediately and tell the user which tasks must be finished first. It is also instructed not to fill gaps with placeholder charts and not to skip charts for lack of data. Missing external data is handled by gathering it from Yahoo Finance, Bloomberg or similar sources.